**Q: I do our budgeting and want to reproduce the proration math. If we move five people from Standard to Premium mid-month on a monthly Claude Team plan, how is the charge worked out?**

Take the Claude Help Center's example, where the billing cycle starts January 1 and five Standard seats are upgraded to Premium seats on January 15, with 16 days remaining in the month. The prorated cost is:

($100 × 5 seats × 16 days) ÷ 31 days = $258.06

Your payment method is charged the $258.06 on January 15, the day of the upgrade, and it covers the seat upgrades for January. For your budget, note that this figure excludes taxes and relies on US monthly prices that are subject to change.